**Supplying a system prompt in two Anthropic APIs**

Where a system prompt goes depends on which Anthropic API is being called. Writing it into the prompt string, ahead of the first `\n\nHuman:` turn, is the Text Completions API method. Passing it in a request parameter is the Messages API method, and that parameter is named `system`. A reference answer in the evaluation set of the Claude Cookbook "Retrieval augmented generation" guide (July 2024) describes both.